When a Model Context Protocol (MCP) client or server declares an optional extension, it pairs the extension's identifier with an object of settings, and `{}` signals that it has none to pass. What may go inside that object is decided by the extension itself, which defines the schema. These pairs live in the `extensions` map that SEP-2133 (created 2025-01-21, status Final) added to both client and server capabilities. A client entry with settings looks like this:

```json
"extensions": {
  "io.modelcontextprotocol/ui": {
    "mimeTypes": ["text/html;profile=mcp-app"]
  }
}
```